**Q: New to this. What does "time-sensitive information" mean for an Agent Skill, and why is it discouraged?**

It means content that will become outdated. The typical case is an instruction in the Skill that depends on a date:

```markdown
If you're doing this before August 2025, use the old API.
After August 2025, use the new API.
```

That text will become wrong, so leave it out. Lead with only the method that is current, with no date condition attached:

```markdown
## Current method

Use the v2 API endpoint: `api.example.com/v2/messages`
```

The address is a placeholder for whichever API your Skill describes. If the earlier method still deserves a mention, it goes in a separate "Old patterns" section instead of in the main instructions.